**Q: For debugging, I want to log the whole transcript and the ID being continued on each turn of a Claude message thread. Do I have to track both by hand?**

No. The SDK helper for message threads (beta, header `message-threads-2026-08-12`) exposes both. A continue request points at the previous response's `id`, and the helper shows you that value alongside the complete conversation:

```python
print(thread.messages)             # full conversation
print(thread.previous_message_id)  # response id the next turn continues from
```

The conversation is `thread.Messages` in C#, `thread.Messages()` in Go, `thread.messages()` in Java, and `$thread->messages()` in PHP. The ID is `thread.previousMessageId` in TypeScript, `thread.PreviousMessageID` in C#, `thread.PreviousMessageID()` in Go, `thread.previousMessageId()` in Java, and `$thread->previousMessageId()` in PHP.